**What makes a resumption token "invalid"?**

Getting `resumption_token_invalid` with HTTP 400 from the beta Claude Messages API. We generate our own ID for each paused response and pass it as the token. Isn't that how it works?

**Answer:** No, the token has to be the one that came back in the paused response. The code `resumption_token_invalid` means that `resumption.token` is malformed or was not issued by Anthropic, and an ID created by your application falls into the second case.

Take the token from the paused response and send it unchanged in `resumption.token`. Keep your own ID in your own records if you need it. You'll find this code in `error.details.error_code` of the response body.